For payroll accruals, which record compensation and related costs for a period, the `journal-entry-prep` skill in Anthropic's finance plugin offers four considerations. The salary accrual should be calculated from working days in the period versus the pay period. Bonus accruals should reflect plan terms: target amounts, performance metrics and payout timing. Employer-side taxes and benefits (FICA, FUTA, health, 401k match) should be included. PTO/vacation accrual liability should be tracked if policy or jurisdiction requires it.